The `send` helper below is the basic Python SDK pattern for fallback credit, the Claude Messages API beta that discounts a retry after a refusal. It calls `claude-opus-5-5` first and, on a refusal, repeats the request on `claude-opus-4-8` with the returned token. Passing `anthropic.omit` leaves the parameter out when no token exists.

```python
client = anthropic.Anthropic()
messages = [{"role": "user", "content": "How do I prevent buffer overflows in C?"}]

def send(model, messages, token=None):
    return client.beta.messages.create(
        model=model,
        max_tokens=1024,
        cache_control={"type": "ephemeral"},
        messages=messages,
        fallback_credit_token=token or anthropic.omit,
        betas=["fallback-credit-2026-07-01"],
    )

response = send("claude-opus-5-5", messages)
details = response.stop_details
if details and details.type == "refusal":
    response = send("claude-opus-4-8", messages, details.fallback_credit_token)
print(response.model)
```